**Q: I've collected the user's answers to Claude's clarifying questions. What exactly does my Claude Agent SDK callback return? I figured just the answers dict.**

Return an allow result, and make its updated input carry two things: the original `questions` array from the `AskUserQuestion` call, which is required for tool processing, and your `answers` object mapping question text to selected labels. From `can_use_tool` in Python:

```python
return PermissionResultAllow(
    updated_input={
        "questions": input_data.get("questions", []),
        "answers": {
            "How should I format the output?": "Summary",
        },
    }
)
```

From `canUseTool` in TypeScript:

```typescript
return {
  behavior: "allow",
  updatedInput: {
    questions: input.questions,
    answers: {
      "How should I format the output?": "Summary"
    }
  }
};
```

Here `input_data` and `input` are the tool input arguments your callback received.